"The Claude Tag guide for startups" is an article that Anthropic published on November 13, 2026, with Michael Segner and Jacqueline Wibowo as its authors. To write it, they spoke with eight high-growth startups about how Claude Tag, the product that brings Claude into Slack channels, works inside their teams. The guide aims to help with a question that startup teams new to Claude Tag ask frequently: "which channels should I add Claude to first?"